Fans ask a sports trivia bot about last night's results, and its developer feeds it with a home-made scraper that breaks weekly. The bot runs on Google Cloud Vertex AI.

Claude's server-side web search tool can take over the lookups. It is generally available on the first-party Claude API, Claude Platform on AWS, Vertex AI and Microsoft Foundry, but not on Amazon Bedrock. On Vertex AI the bot must use the basic version, `web_search_20250305`, because the `_20260209` version with dynamic filtering is not offered there. Foundry deployments Hosted on Azure are limited to `web_search_20250305` too.

Reading one specific page is the job of the web fetch tool, which neither Vertex AI nor Bedrock supports. Web fetch is generally available on the Claude API, Claude Platform on AWS and Foundry, where Hosted on Azure offers only the basic `web_fetch_20250910`.